**I called a Claude Managed Agents endpoint and got a 404. That means the feature isn't there, correct?**

Not necessarily. The launch-your-agent Claude Code skill advises checking the live docs for the exact resource path before assuming that the feature doesn't exist. Its example is deployments, where the name of the docs page differs from the API path. The docs page is called `scheduled-deployments`, but the resource lives at:

```
/v1/deployments
```

So the title of a docs page isn't a safe guide to the URL. The skill's API reference applies a similar rule to field names: if a call fails on one, the live docs win, and you check, adapt and retry once.